**Why are `speed` and `effort` missing on some Claude Code cost data points?**

*I'm filtering `claude_code.cost.usage` for `speed="normal"` and getting nothing. Some points have no `effort` either. Bug?*

No bug. The `speed` attribute has a single value, `"fast"`, set when the request used fast mode. For any other request the attribute is absent, so query for a missing `speed` rather than a `"normal"` value.

`effort` reports the effort level applied to the request: `"low"`, `"medium"`, `"high"`, `"xhigh"`, or `"max"`. It is absent whenever Claude Code sends no effort level, for instance on a model that doesn't support effort. The same OpenTelemetry cost counter carries `model`, an identifier such as "claude-sonnet-5", which you can group by alongside the other two.